**Q: My repo has other git repos inside it. I assumed Claude Code could only switch into worktrees of the top-level one. Is that right?**

No, nested repositories count too. The first time Claude enters a worktree with Claude Code's `EnterWorktree` tool, the `path` it passes may name a worktree of the current repository or, when that repository contains other repositories, a worktree of one nested inside it.

Two limits apply. On Claude Code v2.1.352 or later, a self-hosted environment can refuse a nested repository. This wider choice also holds only on first entry: once the session is inside a worktree, the target must sit under `.claude/worktrees/` of the session's repository. Expect an approval prompt for any worktree outside `.claude/worktrees/`.